Picking the wrong Claude Console organization is a mistake that only support can correct, because there is no self-service way to switch it after linking. Splitting a plan's credit across two organizations isn't possible, and neither is sending credit from two plans into one organization. These limits apply to the monthly API credits of Claude Max, Ultra, and Team plans, so choose the organization in which your building will happen.